**Writing a test fixture for a new rule**

A developer at a recipe app wants unit tests for the code that grants Claude access to hosts, and needs a realistic fake of what comes back after a rule is added.

Creating a domain entry (an allow or block rule in a Claude Tag Bundle) through the Claude Tag API returns the entry with its ID and the defaults filled in. An allow entry sent with only hosts comes back like this:

```json
{
  "type": "bundle_domain",
  "id": "apr_01Tk7mWb4XcQ9dF2yLs8Vn3e",
  "bundle_id": "capp_011CZkZjLP1cWxj5EtMmdgbq",
  "match": {
    "hosts": ["status.example.com"],
    "ports": [443],
    "methods": ["GET", "HEAD", "OPTIONS"],
    "path_patterns": null,
    "condition": null
  },
  "action": { "type": "allow" },
  "read_only": false,
  "created_at": "2026-12-16T10:12:45Z",
  "updated_at": "2026-12-16T10:12:45Z"
}
```

Entry IDs start with `apr_`. Her fixture should keep `path_patterns` and `condition` as null. The API is in beta and limited to Claude Enterprise organizations.